**I hooked my Outlook.com address up to Claude, but the options for sending mail and creating events are missing. Is there an admin I'm supposed to ask?**

No admin is involved for a personal Microsoft account, which you can connect on Free, Pro, Max, and Ultra plans. The features you're describing are the Microsoft 365 connector's write tools, which let Claude draft and send email, manage calendar events, and create or update OneDrive files. They're included with a personal account and stay on unless you turn them off. When they don't appear, click "Microsoft 365" in Claude and check under Tool permissions that those tools are switched on. Admin setup for write tools applies to work or school accounts.